**Q: What skills do I come out of AI Fluency for Scientists with?**

The Claude Academy course AI Fluency for Scientists (beta) lists three abilities that you should have by the end. The first is getting help with the analysis of sensitive data without sharing the data itself. The second is asking for answers that you can check, meaning answers that show the code, the assumptions and the sources behind them. The third is handing off a whole workflow to the AI and then testing whether you can trust the result that comes back.